**Q: If I switch models in Claude Code, that sets how long the responses are too, right?**

No. As Lydia Hallie's July 7, 2026 article on claude.com explains it, the model setting in Claude Code decides two things. It chooses which set of frozen weights (the numbers fixed during training) handles your request, which fixes the overall capability range, and it decides what each output token costs. The number of tokens generated is a separate matter that the model setting does not decide. That count can vary a lot for the very same prompt, depending on how much work Claude decides to do, and the amount of work is what the effort level controls.